**Taking stock of an organization's add-on catalogs**

A new IT administrator at a design agency inherits several catalogs of add-ons that his predecessor set up. He needs to see them all, inspect one, and change it from a Python script.

These catalogs are plugin marketplaces, and the Anthropic Python SDK reads and changes them through `client.organization.plugin_marketplaces`:

- `list(**params)` sends GET /v1/organizations/plugin_marketplaces and returns `SyncPageCursor[PluginMarketplace]`, a paginated result.
- `retrieve(marketplace_id, **params)` sends GET /v1/organizations/plugin_marketplaces/{marketplace_id} and returns one `PluginMarketplace`.
- `update(marketplace_id, **params)` sends POST to that same path and also returns a `PluginMarketplace`.

```python
# client is the SDK client; params holds the update's keyword arguments
markets = client.organization.plugin_marketplaces
page = markets.list()
current = markets.retrieve(marketplace_id)
changed = markets.update(marketplace_id, **params)
```

Reading and updating one marketplace share a URL, so the HTTP verb is what tells them apart: GET for reading, POST for changing.